A 23.6% attack success rate was what Anthropic measured for browser use that lacked its safety mitigations and was deliberately targeted by malicious actors. The figure came from 123 test cases spanning 29 attack scenarios, all run in the experimental autonomous mode like the rest of the safety evaluations. The attacks were prompt injections, meaning hidden instructions meant to trick an AI, and the product under test was the pilot version of Claude in Chrome announced on August 25, 2025.